Mei, an engineering manager, has to present the payment retry logic to a support team tomorrow. The text explanation she got from Claude Code is accurate, but she would have to rebuild it into something visual herself.

She can say how she wants the answer. Naming the format, length, or audience in a Claude Code prompt makes the explanation fit how it will be used:

```text
explain how the payment retry logic works as an HTML page with a diagram, then open it in my browser
```

Here the format is an HTML page with a diagram. She could equally name the audience or ask for a certain length. If Mei finds herself requesting the same format again and again, Claude Code has output styles: setting an output style makes a format the default for every response.